After testing a quiz-generation script, a developer at a trivia-night company switches to server maintenance in the same shell. The script's credentials and base URL are still exported. The next job is replacing the server API key of self-hosted Claude Managed Agents on Docker Compose.

Compose forwards three variables from the terminal to the server, which then uses them for model calls. They must be cleared before any Compose command:

```bash
unset ANTHROPIC_BASE_URL ANTHROPIC_API_KEY ANTHROPIC_AUTH_TOKEN
export COMPOSE_FILE=docker-compose.yml:docker-compose.egress.yml
```

The second line is for stacks with extra Compose files. `COMPOSE_FILE` has to name every one of them, including `docker-compose.yml` and any `docker-compose.override.yml`; the example fits a stack whose only extra file is `docker-compose.egress.yml`. If the stack was given a custom project name, the developer also exports that name as `COMPOSE_PROJECT_NAME` in this terminal.